Connecting the Zoom Video SDK for Linux to a renderer is the job of `VideoDisplayBridge`, and the SDL2-based engine it connects to is `VideoRenderer`. Both sit in a video processing layer between the GTK user interface above and the SDK below. Camera preview is assigned to `PreviewVideoHandler`, while video from remote participants goes through `RemoteVideoRawDataHandler`. This layered design, as described by the video-sdk/linux skill of the partner-built Zoom plugin, belongs to the GTK quickstart template, videosdk-linux-gtk-quickstart.